Working on an insurance FAQ assistant with the Claude API, Amara wants one small Python function that takes a string and hands back the numbers that describe its meaning, so that she can reuse it throughout her notebook.

Those numbers are a text embedding. Anthropic doesn't currently provide embedding generation, so she uses VoyageAI, the recommended provider, with her key stored in `.env` as `VOYAGE_API_KEY`:

```python
from dotenv import load_dotenv
import voyageai

load_dotenv()
client = voyageai.Client()

def generate_embedding(text, model="voyage-3-large", input_type="query"):
    result = client.embed([text], model=model, input_type=input_type)
    return result.embeddings[0]
```

The helper defaults to the `voyage-3-large` model and an `input_type` of `"query"`. The text is passed to `client.embed` inside a list, as `[text]`, and the function returns `result.embeddings[0]`. Running it on a chunk of her FAQ gives Amara the embedding as a list of floating-point numbers.